**Which ready-made IAM policies does AWS ship for Claude Platform on AWS?**

There are five AWS managed policies: `AnthropicFullAccess`, `AnthropicReadOnlyAccess`, `AnthropicInferenceAccess`, `AnthropicLimitedAccess`, and `AnthropicSelfHostedEnvironmentAccess`. Every one of them applies to `Resource: "*"`, so none is confined to a particular workspace.

`AnthropicFullAccess` is the broadest. It grants `aws-external-anthropic:*`, meaning every action under the IAM service prefix of Claude Platform on AWS. `AnthropicReadOnlyAccess` grants the `Get*` and `List*` wildcards together with `CallWithBearerToken`, the action a principal needs in order to authenticate with an API key.